Agent-loop hygiene is the group of Claude API cost levers that keep long agent loops from compounding: context editing (clearing old tool uses or thinking), compaction (server-side summarize-and-continue), client-side pruning of bulky tool results, and subagents that absorb heavy steps in a nested loop. These levers are relevant only when a workload's cost profile shows deep loops with bulky results that accumulate. Short loops never trigger them, so in a short loop the added machinery is pure overhead.